**Q: Right after `initialize`, I see an extra `GET` request to my MCP server that I didn't trigger with any tool call. What's it for, and will it still be there on the new protocol version?**

That `GET` is the standalone notification stream. A legacy Streamable HTTP connection (MCP before the 2026-07-28 revision) opens it once `initialize` is done, and it carries notifications that aren't tied to any particular request.

It is gone on the new version: modern, 2026-07-28 connections never open this stream. If you are staying on legacy and your server can't serve a second concurrent request, the MCP Inspector can skip the stream through the legacy-only **Suppress Notification Stream** option in **Server Settings**.